Check the platform first when a computer use request to Claude Opus 5.5 comes back with a 400 error. At the September 22, 2026 launch, Amazon Bedrock still accepted the earlier `computer_20251124` tool for this model, but the Claude API and Claude Models on Google Cloud (Google managed) rejected it. Requests on either of those two platforms needed to switch to the toolset named `computer_toolset_20260801`.